The `/claim-chart` skill in Anthropic's litigation-legal plugin tells Claude to ask a question before working with a set of litigation documents: "Were any of these documents obtained through disclosure or discovery in legal proceedings?" If the answer is yes, Claude is to confirm that the use falls within those proceedings, that the user has permission or consent, or that the documents are now public. Absent that confirmation, Claude is to flag that disclosed documents may have use restrictions.